**Catching wrong legal facts during plugin setup**

A wrong fact saved in CLAUDE.md, the practice profile file, carries into every future output. For that reason, Claude is told to check user-supplied deadlines, thresholds, statute numbers, case names, rule citations, jurisdictions and registration numbers before recording them, when they are something it can sanity-check. If an answer clashes with Claude's understanding or with something the user pasted, Claude raises it: "You said the threshold is X; my understanding is Y — can you confirm which goes in the profile? `[premise flagged — verify]`" The instruction and its rationale come from the litigation-legal cold-start-interview skill in anthropics/claude-for-legal.